**Q: What are the `tool-results` and `mcp-tasks` folders inside my Claude Code session directory? And where do files go when Claude saves them from a connector?**

Both folders live in `~/.claude/projects/<project>/<session>/`.

* `tool-results/` holds large tool outputs spilled to separate files, messages of yours that were too long to send in full, and full-size copies of images returned by MCP (Model Context Protocol) tools.
* `mcp-tasks/` holds what a resumed session needs to follow its running MCP tasks again, plus results of finished tasks that Claude hasn't read yet.

Files Claude saved from a connector go to a different place: `~/.claude/projects/<project>.<hash>/connector-downloads/`. Claude Code deletes the contents of all three locations once they are older than `cleanupPeriodDays`, 30 days by default.